**The Claude Approvals check and its title**

The check named **Claude Approvals** is added to each GitHub pull request that Approvals evaluates. Its title says what is still needed, such as **Waiting on human review from any person (1/2)**. A title that starts with **(observe mode)** means that the policy, the repository's file of approval rules, wasn't enforced when the check ran. In observe mode the check only shows what the policy would decide. Approvals is in public beta on Team and Enterprise plans.